Gumroad, an e-commerce platform for digital creators, uses Claude to empower every team member to have a meaningful impact on its product, according to Anthropic's case study on the company. The study names three outcomes that Gumroad has seen with Claude: improved customer support, faster feature shipping, and the creation of a "just fix it" culture across the company.